# Decision guide: which `installationPreference` fits your plugin?

This guide is for administrators of Claude Desktop on 3P who deploy plugins by copying them into the system-wide `org-plugins/` directory. Each plugin's manifest, `.claude-plugin/plugin.json`, can carry an `installationPreference` field whose value is `"available"`, `"auto_install"`, or `"required"`. Two questions settle the choice.

**Question 1: Should the plugin arrive without the user doing anything?**

If not, choose `"available"`, or leave the field out, since `"available"` is the default. The plugin then waits for users to install it themselves. This suits a plugin that only some people will want.

If it should arrive automatically, go on to the second question.

**Question 2: May a user opt out?**

Both remaining values install the plugin automatically. They differ in what happens afterwards.

| | `"auto_install"` | `"required"` |
| - | - | - |
| Installs automatically | Yes | Yes |
| **Uninstall** option | The user can uninstall | Hidden |
| After removal | A plugin the user uninstalled stays uninstalled | A removed copy reinstalls at the next sync |

Pick `"auto_install"` to give everyone the plugin as a starting point while letting individuals drop it. Pick `"required"` when every user has to keep it.

**When the decision applies**

Editing `installationPreference` doesn't act on users the moment the file is saved. The new value takes effect at the next sync, and Claude Desktop syncs when it launches or when a session starts.